Product designers at a software company prefer a desktop app to a terminal. Their IT administrator already runs the Claude apps gateway, a self-hosted service that signs developers in with corporate SSO and routes Claude Code traffic to the company's model provider, and wants the designers on it too.

Claude Desktop works with the gateway, but only with opt-in. The administrator opts the relevant policy in with a `desktop` key. On the client side, `bootstrapUrl` in Claude Desktop's managed configuration is set to `<listen.public_url>/user/bootstrap`. The gateway server must run Claude Code v2.1.203 or later, so an older server needs an upgrade first.

Once connected, Claude Desktop sends model requests from every enabled tab through the gateway. Anyone who uses both the Claude Code CLI and Claude Desktop signs in to each separately.